**The auth0-to-descope skill**

`auth0-to-descope` is one of the skills in the Descope plugin listed in the Claude marketplace. Its description says to use it whenever anyone asks about migrating from Auth0 to Descope. Two kinds of asker are named explicitly: a developer doing the migration themselves, and a technical lead evaluating the move.